# Reference card: the Create key dialog in the Claude Console

The **Create key** dialog issues Developer API keys, the secrets that code uses to call Claude through the Claude API.

**Reaching the dialog**

Sign in at platform.claude.com, or create an account if you have none. Go to the API keys page at `platform.claude.com/keys/api-keys` and click **Create key**. Your role must be one that allows key creation. The dialog may open by offering other ways to connect; in that case, click **Somewhere else** to continue. You then give the key a name and fill in three settings.

| Setting | What it controls | Watch for |
|---|---|---|
| **Expires** | How long the key lasts | It is fixed at creation and can't be changed later |
| **Linked account** | Who the key acts as | It determines the key type |
| **Scope** | The workspace the key works in | **Organization** adds a header requirement |

**Linked account values**

| Value | Resulting key | Restriction |
|---|---|---|
| Your name, marked **(you)** | Personal key | |
| A service account | Service account key | Only organization admins can pick one |
| **Not linked** | Legacy workspace key | Don't use it for new integrations |

**Scope values**

Picking a workspace gives a key that works in that workspace. A key that has to serve several workspaces takes the **Organization** scope instead. With an organization-scoped key, each Claude API request must carry the `anthropic-workspace-id` header naming the workspace.

Think about **Expires** before you confirm the dialog, since a lifetime chosen by mistake cannot be edited on that key afterward.